"Threat" and "vulnerability" are distinct terms in the Claude Cookbook vulnerability detection agent (April 2026), built with the Claude Agent SDK. A threat, such as "attacker achieves memory corruption via untrusted file parsing", survives a patch. A vulnerability, such as a line that doesn't bounds-check `len`, does not survive one. The pipeline's find loop hunts vulnerabilities. Its threat model, which asks what could go wrong, who would do it and which outcomes matter, tells the find loop where to hunt and tells the triage step how to score.